**Q: I do the final read-through before contracts leave our team. Is there anything in Definely's Claude plugin for proofreading or for listing problems?**

Three of the Definely plugin's 20 tools cover proofing and issues. Its Claude marketplace listing shows them as:

- `get_proof_issues_in_this_section`
- `get_proof_summary_for_document`
- `get_issues_list`

As the names indicate, the first refers to proof issues at the level of one section, the second to a proof summary for a document, and the third to an issues list. Definely describes its plugin as structured contract review tools for legal teams, and its listing says its MCP (Model Context Protocol) server can be used to catch broken links and inconsistencies.